**Timeline: Hebbia's path from retrieval tools to an autonomous knowledge worker**

The Claude customer case study on Hebbia, an AI platform for knowledge work, describes a starting problem, a product in use and two forecasts. The future stages count from the time of the case study.

**The starting problem.** Data volumes were growing, and the case study contends that traditional retrieval methods such as RAG (retrieval-augmented generation) could not cope with the nuance, context and scale that real insight demands. Hebbia Product Manager Divya Mehta reported that 84% of real-world queries defeat basic AI chat applications. Those questions called for comprehensive analysis of vast data spread over multiple documents, and fetching relevant text was not enough.

**At the time of the case study.** Hebbia's Matrix let users analyze hundreds of documents simultaneously, with Claude contributing in four ways when a query came in:
- It generated prompts for complex analysis.
- Claude Haiku (no version stated) provided metadata and quick summaries.
- It offered detailed analysis of technical documents.
- It supported natural language interaction, so users wrote no technical prompts.

**Three months out (forecast).** Mehta predicted that a user would simply drop a folder into Hebbia. The platform would then orchestrate the analysis, divide the material by category, run all the matrices and create the final report.

**Five years out (forecast).** Hebbia saw AI evolving to true autonomy and working beside humans as a partner in knowledge work. The company's name for its vision was a fully autonomous AI knowledge worker.